A general counsel wants to read through what his privacy team's AI tooling has recorded about their practice, and he asks for an outline before opening the file.

For the privacy-legal plugin in Anthropic's claude-for-legal GitHub repository, that record is the practice profile that the cold-start-interview skill writes. Its template has ten sections, in this order:

1. Who we are
2. Who's using this
3. Available integrations
4. DPA playbook
5. Privacy policy commitments
6. PIA house style
7. DSAR process
8. Escalation
9. Seed documents
10. Outputs

DPA stands for data processing agreement, PIA for privacy impact assessment and DSAR for data subject access request. The seed documents are the three items that the interview reads: the privacy policy, the DPA template and one reference PIA. After writing the profile, the skill tells the user that the DPA playbook is the part to check hardest.